No waiting period applies when a Claude Pro subscriber moves from monthly payments to yearly ones. A person who makes the change partway through a paid month is on an annual billing period right away, with the unused part of that month handled as a credit. The action that triggers this immediate change is clicking "Confirm subscription" after reviewing the annual price in the Settings > Billing flow.